Mei runs a university research lab and senses that it isn't quite prepared for AI agents as teammates. Her notes hold scattered worries about buried files and fuzzy responsibilities, yet she has no idea how to turn them into next steps.

The organizational checklist lesson in Claude Academy's course "Building Effective Human-Agent Teams" includes an exercise for this, titled "Try it: how ready is your team?" The learner rates five statements about their team. Those answers build a prompt, which the learner can take to Claude to turn the gaps into a plan.

Mei rates the five statements with her lab in mind, then brings the resulting prompt to Claude. The same lesson covers five readiness areas: open and searchable information, written owners, the right tools, checks on agent work, and a written north star, meaning a clear goal.